Adding or editing a GitHub Actions workflow must not remove the safeguards around jobs that call Claude, according to the CLAUDE.md of anthropics/claude-agent-sdk-typescript. Three safeguards are in place, and coding agents are told to preserve all of them: a runner with an egress firewall (`ubuntu-24.04-firewall`), an allow list of network hosts (`.github/egress-firewall.yaml`), and auto permission mode (`--permission-mode auto`).